# Claude Duet: What It Is and How It Changed at Release

Claude Duet is Anthropic's proactive agent. "Proactive" here describes how its work begins: Claude Duet checks the tools a user has connected to it, such as email and a calendar, and picks up tasks without waiting to be asked.

The product was first offered as a research preview. On December 10, 2026, Anthropic announced that Claude Duet was out of research preview and that there was no waitlist.

## Four changes in the released version

Anthropic said that what it had learned shaped the version of Claude Duet that rolled out that day. The company named four ways:

1. It finishes more of the work.
2. It interrupts the user less often.
3. It integrates more deeply with other Claude products.
4. It shows the user more of what it is doing.

## When it asks before acting

An agent that starts tasks unprompted raises the question of when it pauses for the user. According to Anthropic, Claude Duet is built to check with the user before it takes important actions, and the company's examples of such actions are sending an email and making a purchase.

That statement comes with a limit. Anthropic says Claude Duet won't always ask first. The example it gives is a task the user has scheduled: when Claude Duet runs such a task, it may go ahead without checking in.